Which credentials and which organizations can read a tunnel's CA certificate through the Anthropic Terraform provider? The answer is defined by reference to `anthropic_beta_tunnel`: the API takes the identical set of credentials and organizations for both. If your setup is accepted for `anthropic_beta_tunnel`, it meets the credential and organization conditions for the certificate data source too, which is called `anthropic_beta_tunnel_certificate`.